# Decision guide: which MCP Inspector step fits the question?

The MCP Inspector tests Model Context Protocol (MCP) servers through a CLI mode (`--cli`) and a web client. The table matches common questions to the right step.

| Question | What to do |
| - | - |
| Which input makes this tool misbehave? | Explore in the web client, using its schema-driven forms, rendered results and adjacent Protocol tab. |
| Does the server hold up under bad or awkward requests? | Send invalid inputs, omit required prompt arguments, and make concurrent calls. |
| Is one protocol era enough for an HTTP server? | No. Test under both `legacy` and `modern`. |
| How does a finding become a CI check? | Pipe CLI output produced with `--format json` into `jq -e`. |
| How does CI avoid an interactive login? | Run the CLI with `--stored-auth-only`. |

**On protocol eras.** The advice to cover both eras applies to HTTP servers. The Inspector uses `legacy` unless told otherwise, so the 2026-07-28 behavior must be selected by setting `modern` or `auto` in Server Settings or as `protocolEra` in the catalog file. An ad-hoc target takes `--protocol-era legacy|auto|modern` at launch.

**On CI.** The JSON format and the auth flag are used together. With `--stored-auth-only`, a run that has no token stops promptly with a failure rather than beginning interactive OAuth. In the command below, `<target>` is a positional stdio command or `--server-url <url> --transport http`, and `<filter>` is the jq expression being asserted:

```bash
mcp-inspector --cli <target> --method tools/list --format json \
  --stored-auth-only | jq -e '<filter>'
```